**Q: I left a Python script running in `tmux` on my SSH server, opened a new Claude Science chat, and the script broke. Some packages seem to be gone. What happened?**

This matches a disk cleanup. When Claude Science SSH chats don't share package environments, as on a machine that uses Slurm or a network home folder, starting a chat can delete inactive chats' Python and R packages to free space. A program still running with those packages, such as yours in `tmux`, can break.

Your work files stay. If you return to the affected chat, Claude reinstalls its packages, except ones that were added with shell commands. Next time, ask Claude to create a separate environment for a long-running program before you start it.